A company whose AWS bill must fit under a fixed monthly ceiling, frequently one funded by credits, may have questions about a pull request or another infrastructure-as-code change, such as a Terraform change. That company and those changes are the intended use of the `cost-regression-check` skill, part of the AWS Startups Solution Architecture plugin available in the Claude marketplace.